A permission value that your C# client doesn't recognize must not lead to executing a custom tool (one your code runs) in Claude Managed Agents (beta); raise an error instead. The three handled values work as follows: run immediately on `"allow"`, seek approval on `"ask"`, and stay silent on `"deny"` because the server replies to that call. Apply this branching to every `BetaManagedAgentsAgentCustomToolUseEvent` that has no result yet.

```csharp
if (e.Value is BetaManagedAgentsAgentCustomToolUseEvent call)
{
    switch (e.EvaluatedPermission?.Raw())
    {
        case "allow": await Run(call); break;            // Run is your function
        case "ask": await RequestApproval(call); break;  // so is RequestApproval
        case "deny": break;
        default: throw new InvalidOperationException($"Not running {call.ID}");
    }
}
```